After a merger, a media company plans to delete a subsidiary's Claude Enterprise organization. A developer maintaining the log collector assumes the subsidiary's security sign-off history will vanish with it, and that the collector can keep using the subsidiary's key for a final pull afterward. Both assumptions are wrong.

The history consists of attestation activities from Security posture, the claude.ai page that compares settings with Anthropic's recommended controls; an attestation is a person's recorded statement about a control. Deleting the organization does not remove these activities from the Compliance API Activity Feed, which retains activities for 6 years.

The organization's own keys, however, stop working when it is deleted. Any final pull that depends on the subsidiary's key has to run before the deletion, with the `read:compliance_activities` or `read:org_audit` scope.